A team that wants its own systems to hear about enforcement actions on its organization's user profiles can have Claude Platform send events about them. The team registers a webhook endpoint, and events concerning those enforcement actions arrive at it. The feature that provides this registration is called organization webhooks.